# Code review: creating a `wag` credential with the `ant` CLI

A pull request adds a vault credential for workload authorization grants (beta) in self-hosted Claude Managed Agents. A `wag` credential is the vault entry with which the server gets an OAuth token for an agent that calls a given MCP server. This deployment's authorization server is Keycloak.

```bash
ant beta:vaults:credentials create \
  --vault-id vlt_011CZkZDLs7fYzm3hXhGLUvx \
  --display-name Tickets \
  --beta self-hosted-2026-12-01 \
  --auth '{type: wag, mcp_server_url: "https://mcp.example.com/tickets"}'
```

**The beta list is incomplete.** `--beta` replaces the CLI's default beta instead of adding to it, so `managed-agents-2026-04-01` must be named as well. There is no need to add `self-hosted-2026-12-01` to the other setup calls, since creating the credential is the one request that requires it.

**The scope is absent.** With no `scope`, the authorization server's rules decide what access the agent gets. On Keycloak, always supply one. The value is a list of scopes separated by spaces.

**Keep `--auth`.** Do not move the `auth` object to standard input. Some `ant` releases discard `scope` from standard input and report no error.

```bash
ant beta:vaults:credentials create \
  --vault-id vlt_011CZkZDLs7fYzm3hXhGLUvx \
  --display-name Tickets \
  --beta managed-agents-2026-04-01,self-hosted-2026-12-01 \
  --auth '{type: wag, mcp_server_url: "https://mcp.example.com/tickets", scope: "tickets:read"}'
```

**Read what comes back.** After the corrected command runs, look for `tickets:read` in the response. When a scope or tenant that you sent is missing or `null`, delete that credential and create it again.